**A "skipping" message on the first renewal test**

Seeing `server certificate not yet due for renewal; skipping` on a freshly installed Claude Enterprise MCP tunnel is the expected result. In a Docker Compose deployment, the server certificate of the proxy (`mcp-proxy`) is valid for 90 days, and renewal happens only when the remaining time is 30 days or less. The message comes from a test run of the setup component's `renew-cert` command, with your deployment directory in place of the sample path:

```bash
cd /path/to/mcp-tunnel && docker compose run --rm -T setup renew-cert --output=dir:/data --renew-before=720h
```